A novelist who avoids terminals and secret keys wants Claude to keep track of her story's details across sessions. She has added a memory plugin and now dreads the sign-in, expecting to install a command-line program or copy a long string of characters from a settings page.

With the Kemory Plugin, signing in takes one command:

```
/login
```

The plugin's Claude marketplace page describes it this way: "Sign in to Kemory in the browser — no CLI to install, no API key to paste". A CLI is a command-line interface, the kind of program she hoped to skip, and an API key is the string she expected to copy. Neither is part of the process. She runs `/login` and completes the Kemory sign-in in her web browser.